A game studio's quest-writing agents run on Google Cloud models through a server the studio hosts. A colleague whose team uses Amazon Bedrock switched to a just-released Claude model without touching any settings, and the studio's developer expects the same.

The provider makes the difference. On a self-hosted Claude Managed Agents server, `inference.provider` selects where model calls go. Under `bedrock` or `anthropic`, the server usually finds a newer model in the provider's model list. Under `vertex` (Claude Models on Google Cloud, Google managed) or `foundry` (Microsoft Foundry), a model newer than the server's release has to be added to `model_id_overrides`.

For the studio's `vertex` server, the steps are to add the model to `model_id_overrides` in the settings file and then restart the servers. When the account uses the Claude API ID for the model, that ID is mapped to itself.